# Comparison: long runs at Nuro and short bursts at Gusto

Kai Zhou of Nuro and Chad Kunsman of Gusto both rely on Claude Code's auto mode, where a classifier screens each action in place of an approval prompt. Their working patterns, described in an Anthropic article of August 7, 2026, differ sharply.

| | Kai Zhou, Nuro | Chad Kunsman, Gusto |
|---|---|---|
| Role | Staff software engineer | AIT Cloud Engineering team member |
| Session pattern | Usually three or four parallel sessions | Short, twenty-minute bursts |
| Exception | Work touching other teams, such as Pull Request reviews on his behalf | His most sensitive work on production infrastructure: Terraform, AWS, direct POST calls against live APIs |
| Fallback | Interactive mode, reviewing each one before it goes out | Accept edits, verifying each tool call by hand |

Zhou said that auto mode covers 100 percent of his coding work. His team also uses it for long-running research agents that hill-climb the evaluation metrics behind Nuro's autonomous-driving stack. Overnight, such an agent can study false negatives that the evaluation suite flagged, draft a proposal, run experiments and continue iterating.

Kunsman was not looking for longer runs. His work covers endpoint investigations, log audits, connector management and doc ingestion across a stack of MCP servers. He said: "Given the protection against prompt injection, and the way it checks that what you're doing actually lines up with what you asked for, it's the better choice than bypass permissions and far faster than permission prompts."

His judgment about modes operates inside Gusto's defense-in-depth setup. The company sends MCP traffic through a governed proxy layer that has tool guards and prompt inspection, which scopes agent permissions tightly before auto mode weighs in.